Project coordinator Benedikt copies due dates from Anthropic's messages into the calendar at his architecture-software firm. He plans to answer a case on the last day shown and assumes that the case stays open until then.

That assumption is unsafe. The date comes from `respond_by`, a field on notices returned by List Review Notices (`GET /v1/compliance/review/notices`) in the Claude API's beta Compliance API. It is the time by which Anthropic asks for an answer, given as a date-time, or null when there is no deadline.

Two caveats apply. Missing `respond_by` changes nothing on a case. And the time to respond to a case can end before `respond_by`, so the field does not guarantee that a response is still possible up to that moment. Benedikt schedules his answers early and creates no calendar entry when the value is null.